Priya maintains a Model Context Protocol (MCP) server that books meeting rooms. Halfway through a booking it sometimes discovers that nobody said how many people will attend, so it gives up with an error telling the person to start over with more detail.

MCP has a standard mechanism for this gap, called elicitation. It lets a server ask the user for additional information through the client while an interaction is under way. The question occurs nested inside another MCP server feature, so Priya's server can gather the headcount dynamically. The client sits between server and user and keeps control over the interaction and over what data is shared.

Under the 2026-07-28 specification, her server sends an `InputRequiredResult` containing an `elicitation/create` request. A headcount is ordinary structured data, which suits form mode, provided the client has declared support for that mode.